A scheduled task in Claude Desktop can run a Claude in Chrome workflow automatically once that workflow runs reliably. The user opens Claude Desktop, sets up the scheduled task with the workflow's prompt, adds a line asking Claude to use Claude in Chrome, and sets the task to require the computer. It works only while the computer is awake, with both Claude Desktop and Chrome open. Claude in Chrome is the browser extension available on paid plans.